Overnight, an agent works through five years of maintenance logs for a bike-share operator. By morning the session is idle, yet no summary exists and the event log shows no ending for the batch of work.

This pattern fits a paused workflow run in Claude Managed Agents (beta). A workflow run is one execution of a program the agent wrote to coordinate many agents. A running run is expected to hold the session in `running`, but a paused run does not, so the session can go idle while the run is still open. Reaching the session's budget is one example: the idle arrives with the stop reason `budget_reached`.

The operator's code should read the stop reason and keep the job unfinished until `workflow_run.status_ended` arrives. At `budget_reached`, a `user.message` returns 400 until the budget is raised or removed. Doing so also resumes runs that the budget paused, unless an interrupt paused them too.